**Platform note: where Amazon Bedrock differs for computer use**

Amazon Bedrock treats the earlier computer use tool, `computer_20251124`, more leniently than other platforms do, but only for some Claude models. Computer use is the tool that lets Claude operate a desktop, and its current form is the computer toolset, `computer_toolset_20260801`.

| Model | `computer_20251124` on Amazon Bedrock | `computer_20251124` off Bedrock |
|---|---|---|
| Claude Opus 5.5 | Accepted | 400 on the Claude API and Google Cloud |
| Claude Sonnet 5.5 | Accepted | 400 on the Claude API and Google Cloud |
| Claude Fable 5.2, Claude Mythos 5.2 | The one exception to rejection | Rejected everywhere else |
| Claude Opus 5.6, Claude Sonnet 5.6 | 400 | 400 |

Two practical cases follow. A Bedrock application on Claude Opus 5.5 or Claude Sonnet 5.5 can keep the earlier tool, yet the same request fails once it is sent to the Claude API or Google Cloud, where both models accept only the toolset. A Bedrock application that upgrades to Claude Opus 5.6 or Claude Sonnet 5.6 loses the exception without changing platform, because the earlier tools return a 400 on those models on Bedrock as well. It has to use the toolset.

The exception never extends to the still older `computer_20250124` for these models: no platform accepts it for Claude Sonnet 5.5, and Claude Fable 5.2 and Claude Mythos 5.2 reject it everywhere.

Claude Fable 5.2 and Claude Mythos 5.2 take the toolset wherever computer use is offered. For Claude Fable 5.2, that includes Claude Platform on AWS.